**Hi! New-ish user here. Around mid-October 2025 Claude Code seemed to start quizzing me a lot more while planning. Was that a real change or am I imagining it?**

It was a real change. Claude Code 2.0.21, dated October 18, 2025, added an interactive question tool, and its release notes said that Claude would ask questions more often in plan mode. Two other additions shipped in that version. Claude Code gained support for the MCP `structuredContent` field in tool responses, which matters if you use MCP servers whose tools return that field. Users on the Pro plan also got Haiku 4.5 as a model option.